A freelance developer is connecting Claude to a client's internal scheduling server on a single VM. She expects to script the tunnel creation and certificate generation herself.

The reference `docker-compose.yaml` for MCP Tunnels (private beta) already has a one-time `setup` service for provisioning. It sits in the `setup` profile, reads the Tunnels API token from `API_TOKEN`, and mounts `./tunnel-data` at `/data`. This excerpt omits the hardening settings:

```yaml
setup:
  image: us-docker.pkg.dev/anthropic-public-registry/images/mcp-gateway@sha256:62ddf0897778c80997ca789189a8a0bd63df241659d661ff9d5b0e06b5ee1dcd
  entrypoint: ["/setup"]
  command:
    - init
    - --api-url=https://api.anthropic.com
    - --output=dir:/data
    - --token-version=1
  environment:
    - API_TOKEN
  volumes:
    - ./tunnel-data:/data
  profiles: ["setup"]
```

She exports the token and runs the service:

```shell
read -rs API_TOKEN && export API_TOKEN

docker compose run --rm setup
```

It creates the tunnel, generates a CA and server certificate, and registers the CA with Anthropic. She revokes the API token before proceeding.